The PostHog connector for Claude accepts analytics queries in two forms, according to its Claude marketplace listing: a user can query using HogQL or ask in natural language. The listing also says that results include inline charts, which let the user visualize trends without leaving the conversation with Claude.